**Open workflow runs as a trigger for turns**

A workflow run that ends after its agent is unpaused, such as by reaching its time limit, can cause the agent to start a turn with no message. This applies to agents on a self-hosted Claude Managed Agents server. To prevent it, end each session's runs, wait until they leave the list of open runs, and unpause the agent only after that.